**What a client does after a version rejection**

Jonas develops a desktop note-taking app that connects to Model Context Protocol (MCP) servers chosen by its users. When a server turns down the app's protocol version, the app resends the same request three times and then shows an empty panel.

MCP revision `2026-07-28` describes the recovery. The rejection arrives as an `UnsupportedProtocolVersionError` (JSON-RPC code `-32022`), and its `data` includes a `supported` list of the server's versions. The client SHOULD select a mutually supported version from that list and retry the request. If no compatible version exists, it SHOULD surface an error to the user.

Jonas rewrites the handler in two branches. It compares `supported` with the app's own versions and retries with a match. With no match, it stops and shows a message telling the user that the app and server share no protocol version.